**If I edit one old message, is all of Claude's thinking in that conversation ruined, including future turns?**

No, the damage is bounded. Under the prefix check for Claude models with preserved thinking (Claude Haiku 5.5, for instance), a change invalidates only thinking blocks that already come after it. Earlier thinking survives, and whatever Claude thinks after the change is valid. Picture three finished turns and a fourth being added:

- Edit the message in turn 2: thinking 1 stays valid, thinking 2 and 3 turn invalid, and thinking 4 is valid.
- Change `system` or `tools`: thinking 1, 2, and 3 all turn invalid, and thinking 4 is valid.
- Only append message 4: all four blocks are valid.